With twenty minutes before deadline, a freelance journalist named Kofi has a 900-word background brief drafted by Claude and no time to check every line. He needs to know where errors are most likely to sit.

Claude Academy's lesson on Next Token Prediction, the word-by-word process behind generative AI, points him to the details. Fabrication concentrates in specificity: names, dates, statistics, citations, URLs and quotes. The working rule is that the more precise a claim is, the more it warrants verification. Kofi therefore highlights every person's name, year, percentage, cited report, link and quoted sentence in the brief, and checks those first against material he can confirm independently. A general sentence explaining a common concept ranks lower on his list than an exact figure attributed to a named author.